At a small events agency, Fatima wants her Linux bot to join a video session as an ordinary attendee. She copied a token generator from an example, called it without thinking about roles, and now wonders which role the bot will get.

In the Session Join Pattern guide of the partner-built Zoom plugin, found in Anthropic's knowledge-work-plugins repository, the role is set by `role_type` in the Zoom Video SDK JWT, the signed token used to join. A value of 0 means participant and 1 means host. Both generator functions in the guide default to 1: the Python one declares `role_type=1` and the Node.js one declares `roleType = 1`. Leaving the argument out therefore produces a host token.

To join as a participant, Fatima passes 0 explicitly:

```python
jwt_token = generate_video_sdk_jwt(SDK_KEY, SDK_SECRET, SESSION_NAME, role_type=0)
```